**Q: I've done Server-to-Server OAuth with Zoom before. For a Team Chat bot, is it basically the same pattern with a different grant type?**

That's right, with chatbot-specific scopes as the other difference. The `zoom-oauth` skill in the partner-built Zoom plugin from Anthropic's knowledge-work-plugins repository says a Team Chat bot uses the client authorization flow, also called the chatbot flow. It treats `examples/s2s-oauth-basic.md`, the minimal Server-to-Server (S2S) example, as a similar pattern with a different grant type: the chatbot flow uses `client_credentials`, while S2S uses `account_credentials`. For scopes, the skill points to `concepts/scopes-architecture.md`, which covers the chatbot-specific ones, and the flow itself is explained in the chatbot part of `concepts/oauth-flows.md`.